**For Claude's bash tool, I've written up a list of dangerous commands to refuse. Good enough as validation?**

Turn it around and use an allowlist. What you have is a blocklist, which only stops commands you thought of in advance and misses anything you didn't anticipate. An allowlist names the commands that are permitted and rejects all others. In Python it can begin as a simple set:

```python
ALLOWED_COMMANDS = {"ls", "cat", "echo", "pwd", "grep", "find", "wc", "head", "tail"}
```

With the Claude API's bash tool, your application runs the commands Claude requests, so it decides which commands to accept and which shell operators, such as `&&` or `|`, to allow. For actual enforcement, also isolate the session in a container or virtual machine.